**Counting survey submissions from the compliance feed**

Counting submission records in the Claude API's `GET /v1/compliance/activities` feed can overstate how many responses an organization's in-app survey received, because retrying a submission may log the same response several times. The answers themselves are not in these records either. Each entry shows that a member responded and which survey they answered, identified through `survey_id`. The activity type for these entries is `claude_survey_response_submitted`.